**Q: We have a pile of old Disabled rollup rules in TRES Finance. I assume Claude treats those wallets as covered and won't suggest anything new for them?**

No, Disabled rules don't count as coverage. The tres-rollup-rules skill, part of the TRES Finance plugin for Claude Code, tells Claude to ignore them because they are superseded versions and not live coverage. A rollup rule collapses repetitive sub-transactions into one entry per interval, and only Active or Pending ones block a new proposal. Claude is told to note which (account, assetKey, direction) tuples those rules already cover and to skip them, so coverage isn't duplicated. The skill also has Claude study the names of existing rules to learn the organization's naming convention.